# Questions about changing the tool set during async work

These answers cover async tools in the Claude Messages API. A running result marks a call as still in progress, a late result follows in a later request, and the wait tool is what Claude calls to wait on such work.

**Can a tool added partway through run asynchronously?**
Yes. With mid-conversation tool changes, which are in beta, a custom tool defined in a `tool_addition` block supports async calls.

**Does that also work on a message thread?**
Expect trouble. On a thread, a running or late result for a tool defined by `tool_addition` should be expected to return a 404 error with the code `thread_not_found`. The same error is expected for either kind of result after a response whose server tool call, MCP connector call, or run of Claude's code is unfinished.

**My thread has no wait tool. Can a later request add it to `tools`?**
No. Only the create request that starts a thread sends `tools`; continue requests can't. Replay the conversation in a new create request that declares the wait tool. Since `tools` changes, you leave out `thinking` blocks on some models.

**How do I retire a custom tool?**
Leave its definition in place and withdraw it with a `tool_removal` block.

**What happens to calls already running on a withdrawn tool?**
They continue to accept late results.

**What if my model doesn't have mid-conversation tool changes?**
Reply to any further call with a `failed` result stating that the tool is no longer available.